Declining the security approval dialog for server-managed settings makes Claude Code exit with those settings unapplied. Since Claude Code keeps no memory of the refusal, restarting brings the dialog back, and approval lets work continue under the organization's settings. Doubts about any setting in the list are best taken to the maintainer of the managed settings before approval is given. The message printed on exit is:

```text
Managed settings were not approved; exiting without applying them.
```